`/litigation-legal:oc-status`, the command in Anthropic's litigation-legal plugin that drafts status requests to outside counsel, writes each run to a folder dated by day. The layout is:

```
oc-status/
├── _README.md                       # this file
└── [YYYY-MM-DD]/
    ├── _summary.md                  # what ran, what was skipped and why
    ├── [slug-1].md                  # one email draft per matter
    ├── [slug-2].md
    └── ...
```

Inside the dated folder, every matter drafted gets one markdown email draft, named with the matter's slug (its identifier). A `_summary.md` file sits beside those drafts and records what ran, what was skipped and why.